**How to build the output and OEE tables in the daily-production-report skill**

These steps follow the daily-production-report skill in the Claude for Manufacturing plugin, which writes a plant's morning production report.

*Output against plan.* The production plan and the output export from the MES (manufacturing execution system) may spell one part two ways, such as `PN-4471-B` and `4471B`. A normalization is a rule that treats such spellings as the same part. Dropping the row makes output against plan look broken, and joining it without a word applies a fix nobody approved, so the skill instructs Claude as follows.

1. Apply any normalization already approved, either in the consolidated dataset or on the plant profile's `### Approved normalizations` list, as it stands.
2. Label the variance of every other normalization-dependent match provisional, and show each normalization beside it with both spellings verbatim: `4471B` → `PN-4471-B`, format drift.
3. Ask for a yes on each one. Until it comes, the rows and any total built on them stay provisional.
4. In an unattended run, where nobody can be asked, carry the same provisional table and list the normalizations as "proposed, awaiting approval."

*OEE (overall equipment effectiveness).*

1. Compute it per asset or line, and always show availability, performance and quality separately. Never put 1.0 in place of a missing component.
2. Print the quality convention under the OEE table on every run.
3. If the export has no rework column, the line reads "quality = good ÷ (good + scrap)" and continues "no rework column, so first-pass yield could not be applied."
4. If the export carries rework, quality is first-pass yield, good ÷ (good + scrap + rework), and the line says so instead. The no-rework caveat must never appear against such an export.